**Marketplace auto-update toggle and `current_usage`**

The auto-update toggle for plugin marketplaces arrived in Claude Code 2.0.70 on December 15, 2025, and gave per-marketplace control over automatic updates. `current_usage` came in the same release as a new field in the status line input, the data Claude Code passes to a status line. The field enabled accurate calculations of the context window percentage.